**Q: Swapped my model ID and now thinking type `"enabled"` gives a 400. Did I lose reasoning between tool calls too?**

The new model probably rejects extended thinking, the fixed-budget mode that `"enabled"` selects. Among the models in Claude Platform's thinking-types-by-model list, only Claude Mythos Preview, Claude Opus 4.6, Claude Sonnet 4.6, Claude Opus 4.5, and Claude Haiku 4.5 accept `"enabled"`. All the others in that list return a 400 error for it. You haven't lost reasoning between tool calls, which is called interleaving. On models that reject `"enabled"`, adaptive thinking interleaves with no beta required. The `interleaved-thinking-2025-05-14` beta has no effect on them, so move the request to adaptive thinking and drop the beta.